**A refusal after a failed permission check**

If the rules and hooks were never consulted for a tool call in Claude Code, a verdict rewritten by a person's plugin is not let through, and neither is a run that rejected; both end in a refusal worded by the guarding mod itself. Verdicts those plugins left unrewritten, tightened ones included, are kept. This fallback works from the single run that is readable, and it is the `.catch` on the `tool.check` hook of the sec-default mod, used when that hook fails.